Wen wrote one helper function that calls several of Claude's organization analytics endpoints and always appends the same option to split results by Claude product. It works for connector usage, but the call for chat projects is refused every night and halts the whole job.

The cause is that `/apps/chat/projects` does not support the product dimension. A `product` entry there is rejected whether it appears in `group_by[]`, which breaks results out by a dimension, or in `filter[]`, which scopes results. Both `group_by[]=product` and `filter[]=product:chat` therefore have to be left out of projects requests.

Wen should make the option specific to each endpoint. Get Connector Usage (`GET /v1/organizations/analytics/connectors`), available on a Claude Enterprise plan with a `read:analytics` API key, does accept `product` in both parameters, so that call can keep it.